An architecture firm keeps a folder of house rules for checking floor plans, plus a batch of plan exports for each project. Its engineer wants an agent on AWS to use both and goes looking for upload endpoints.

Claude Managed Agents on Amazon Bedrock (beta) has no Skills API, no prebuilt skills and no Files API, so folders do both jobs. A skill is a folder in the sandbox, which is where the agent's built-in tools run. A new session names the files and folders that it needs in the sandbox.

Amazon S3 is the other location, on one condition: the sandbox must be AgentCore Runtime, which runs the tools in your AWS account. In that case the house rules can be a skill folder in S3, and the session can name the plan exports in S3 buckets. With a sandbox on the firm's own machine, both stay in the sandbox.